The Sessions API runs stateful agent sessions in managed cloud sandboxes. It is part of the Claude API and is in beta, as are the Agents API and the Environments API. Its endpoints include a `POST` to the sessions path and a `GET` on a session's event stream, where `{id}` stands for the session's ID.

```http
POST /v1/sessions
GET /v1/sessions/{id}/events/stream
```